The cold-start interview in the employment-legal plugin, from Anthropic's claude-for-legal repository, falls back to four direct questions when the user shares no jurisdiction document. It asks for every US state with at least one employee, every country outside the US, whether the company is remote-first or office-based, and which state has the most employees. The last answer has a lasting use: the state with the most employees becomes the default jurisdiction whenever a later question does not name one.